The Windows policy warning added in Claude Desktop v18.19841.1 (2026-12-01) covered the case in which machine policy in `HKLM` keeps per-user policy in `HKCU` from applying. The app's log and its diagnostic report named the settings that weren't applied. To make one of those settings take effect, an administrator sets it in `HKLM` and then restarts Claude.